Four lines typed on a phone can be all a small business owner has recorded about a customer's job. That amount counts as enough to begin a proposal, and starting from it is considered better than leaving the owner to write the whole document from scratch. This position on "scrappy notes" comes from the discovery extraction reference of the proposal-builder skill, part of Anthropic's Small Business plugin in the GitHub repository anthropics/knowledge-work-plugins.